A field service company that keeps its clients, invoices, expenses, timesheets, field work reports, schedules and missions in Techpool can work with those records from inside Claude. The link between the two is the Techpool MCP connector. The Claude marketplace offers this capability as a plugin, and the plugin carries the same name as the service, Techpool.